A community forum screens 50,000 old posts for spam with Claude in one bulk job. A few requests were malformed, and the developer's script treats any failure as a reason to discard everything and start over.

That rerun is unnecessary with the Message Batches API, which processes Messages requests asynchronously. Each request is handled on its own, no data leaks between requests, and a failure in one leaves the rest unaffected.

In the retrieved results, every request carries a `result` field with one of four outcomes: `succeeded`, `errored`, `canceled` or `expired`. An `errored` result comes with extra error information. The script can keep the verdicts that succeeded, read the error details to repair the malformed requests, and resubmit only the posts that still lack a verdict.